Three teams at a coupon-verification company run Claude's browser three ways. One starts it in a neighboring container, another connects to a DevTools URL, and the third rents sessions from a hosted browser service. They disagree about which setups need special care and whether their safety checks survive.

The beta browser toolset in Claude's Python and TypeScript SDKs treats all three alike. A browser is remote whenever it doesn't share a filesystem with the process running the SDK, and each of these setups qualifies.

Three checks keep running in the teams' own process: the URL policy (applied to `navigate` calls), request interception, and `confirm`, the callable that approves or refuses a call before it runs. The shipped path checks are the exception. `BetaLocalFilePolicy` (TypeScript: `BetaNodeFilePolicy`) inspects the SDK process's filesystem, so it doesn't protect a remote browser.